Which opt-in does a Messages API call need when it summarizes older turns and keeps later turns whose thinking should stay valid? Compaction and preserved thinking is in beta on Claude Platform, so the call must carry a beta header, and the required one is `compact-2026-09-04`. A test that also sets `thinking.block_binding.prefix_mismatch_behavior`, which controls how a thinking block failing the prefix check is handled, needs `thinking-binding-controls-2026-08-01` as well. In Python, this list is passed as `betas` to `client.beta.messages.create`:

```python
BETAS = ["compact-2026-09-04", "thinking-binding-controls-2026-08-01"]
```